The parsing reference of the plugin-settings skill in Anthropic's plugin-dev toolkit extracts the markdown body of a `.claude/plugin-name.local.md` file, the text below the YAML frontmatter, with a short `awk` program:

```bash
FILE=".claude/my-plugin.local.md"
BODY=$(awk '/^---$/{i++; next} i>=2' "$FILE")
```

The pattern `/^---$/` matches marker lines, `{i++; next}` increments a counter and skips each one, and `i>=2` prints the lines after the second `---`. According to the reference, the command still works when `---` appears in the markdown body.